Once a Claude conversation's early turns have been summarized, the call that resumes the chat is still a beta request, just like the call that produced the summary. In Python, with `history` holding the summary block, the kept turns and the new `user` message, the resuming call looks like this:

```python
response = client.beta.messages.create(
    model="claude-opus-5-6",
    max_tokens=8192,
    betas=["compact-2026-09-04"],
    messages=history,
)
```

Both halves of this flow, called keep-tail compaction on the Claude API, carry the header `compact-2026-09-04`.